An associate at a small law firm keeps her matter documents in Box and has started using Claude. She asks a colleague whether Claude has any guidance suited to legal work with those files, or whether she must spell out every routine procedure herself.

The Box connector for Claude can be used with skills, which guide Claude through common Box tasks and workflows. They come in two kinds. General-purpose skills are not tied to a single field, while industry-specific skills target particular ones. The connector's listing in the Claude marketplace names three fields: financial services, life sciences and legal. The associate's work falls under legal, so she can use the skills for that industry, and the general-purpose skills are there for her common Box tasks.